Marta, a freelance developer who builds booking sites for small hotels, started an automated coding loop in Claude Code before lunch. She came back to find that the client had changed the brief, and she wanted to stop the repetition.

She was using the Ralph Loop plugin, found at `plugins/ralph-loop` in the GitHub repository anthropics/claude-plugins-official. A Ralph loop runs inside the current session: Claude works on a task and tries to exit, and a Stop hook blocks the exit and feeds the same prompt back. Since the hook blocks normal exit, the plugin supplies a separate way to end the loop. That is the command defined in `commands/cancel-ralph.md`, whose description reads "Cancel active Ralph Loop". It cancels the running loop and reports the iteration that the loop had reached.